Amazon Bedrock (bedrock-runtime) has a Messages API model list for effort, Claude's token-spending parameter, that is identical to the Managed Agents effort list on Amazon Bedrock. Each contains 17 models: Claude Fable 5.2, 5.1 and 5; Claude Mythos 5.2 and 5.1; Claude Opus 5.6, 5.5, 5, 4.8, 4.7, 4.6 and 4.5; Claude Sonnet 5.6, 5.5, 5 and 4.6; and Claude Haiku 5.5.